Adding a field like `cache_control` to a tool result in PHP cannot be done by editing the block that the Claude SDK's beta tool runner creates, since no mutation callback exists for it. The application writes its own `tool_result` instead and supplies it to the runner. For that turn the runner then leaves out the append it would normally perform, because the state has been marked as mutated. The call that does both jobs is `$runner->pushMessages()`.